**The add-on isn't there yet**

An engineering lead wants a summary of panel feedback for tomorrow morning. A friend at another company mentioned an HR add-on for Claude Cowork, but his admin controls what gets installed, and it isn't available to him.

He doesn't have to wait. The Human Resources plugin is optional for interview debrief synthesis in Claude Cowork; when an admin manages plugins and this one isn't available yet, the step can be skipped because the prompt works without it. He points Cowork at a folder holding the scorecards, rubric and interview plan, and enters:

```
Synthesize the interviewer scorecards into the debrief brief: where the panel converged, where they split, which signals are strong versus anecdotal, which competencies weren't covered, and the three questions to resolve in the debrief. Do not recommend hire or no-hire; that decision belongs to the panel.
```